An event organiser wants contact details for potential sponsors and expects a pop-up asking "are you sure?" before any credits are spent. He plans to rely on that prompt to catch an oversized request.

With the FullEnrich plugin for Claude, he should not count on it. The plugin's MCP tools, the tools it makes available to the assistant, do not enforce a separate pre-spend confirmation gate. Enrichment, reverse email lookup and search exports consume credits, and the tools themselves do not require an approval step first.

FullEnrich's listing in the Claude marketplace therefore advises users to "review the scope and requested fields with your assistant before execution." For the organiser, that means agreeing with the assistant which contacts are included and which fields he wants, such as work emails or phone numbers, before the action runs.